**Briefing: requirements and limits of the Zoom Cobrowse SDK**

This briefing is for a team planning to deploy the Zoom Cobrowse SDK, which connects a customer on a website with a support agent who views the customer's browser. The points come from the get-started guide in the Zoom plugin (anthropics/knowledge-work-plugins).

**Customer setup.** Customers have nothing to install. The SDK arrives as pure JavaScript from a CDN, without plugins or extensions.

**Transport.** Production deployments must use HTTPS. Plain HTTP is allowed only for loopback or local development.

**Credentials.** Two similarly named keys do different jobs. The SDK Key appears in the CDN URL and in the `app_key` claim of the JSON Web Tokens (JWTs) that authenticate customers and agents. The API Key is for REST API calls, which are optional.

**Agent portal.** Agents connect through the Zoom-hosted portal embedded in an iframe. That iframe's `allow` attribute must carry all five of these permissions:

```html
allow="autoplay *; camera *; microphone *; display-capture *; geolocation *;"
```

In order, they cover media auto-play, camera access, microphone access, screen capture and location services.

**Capacity.** One customer session accepts up to 5 agents.

**Page refresh.** When a customer refreshes the page, the session tries to reconnect on its own, and the window for that attempt is 2 minutes.